# Scenario: one channel or the whole workspace for a guest policy?

Dana administers Slack at a Claude Enterprise organization. A team lead asks that Claude not answer in a design channel while Slack guests are in it. The setting involved is the Claude Tag guest policy, which decides what Claude does when a guest is present. Dana uses the Claude Tag API, a beta (header `experimental-claude-tag-2026-10-21`) available to Claude Enterprise organizations only, through the Python SDK. The relevant methods sit under `client.beta.organization.claude_tag`, and both `slack_channels.update` and `slack_workspaces.update` accept an ID followed by a `settings` dictionary.

**Option A: the single channel.** The team lead supplied Slack's IDs, but a channel update goes to an `slch_` ID. Dana would look it up with `slack_channels.list` and keep the result:

```python
import anthropic

client = anthropic.Anthropic()

page = client.beta.organization.claude_tag.slack_channels.list(
    slack_workspace_id="T01ABCD2EFG",
    slack_channel_id="C05HJKL6MNP",
)

for channel in page.data:
    print(channel.id)
```

Changing the guest policy on that channel can end Claude's running sessions there, so Dana would warn the design team first.

**Option B: the workspace.** Two more leads then ask for the same behavior, and Dana considers one workspace update. The policy travels as an object with a `type` field:

```python
workspace = client.beta.organization.claude_tag.slack_workspaces.update(
    "slws_011CZkZnWa7xPc3uJfZe5LgT",
    settings={"guest_policy": {"type": "restrict"}},
)

print(workspace.settings.guest_policy)
```

With `restrict`, Claude stays silent while a guest is in a channel, and the printed value confirms the result. The possible interruption is broader: sessions can end in the channels that inherit the workspace's policy.

Dana picks option B and announces the time of the change to the whole workspace.